# Code review: two structured output calls in the Anthropic TypeScript SDK

A pull request adds two calls that ask `claude-sonnet-5-6` for JSON. Here is the first, which uses a raw JSON schema:

```ts
import { jsonSchemaOutputFormat } from '@anthropic-ai/sdk/helpers/json-schema';

const schema = {
  type: 'object',
  properties: { primes: { type: 'array', items: { type: 'number' } } },
  required: ['primes'],
} as const;

const message = await client.messages.parse({
  model: 'claude-sonnet-5-6',
  max_tokens: 1024,
  messages,
  output_config: { format: jsonSchemaOutputFormat(schema, { transform: true }) },
});
```

**Reviewer:** The import, the `as const` declaration and `client.messages.parse()` are all right, and the result will be on `message.parsed_output`. `{ transform: true }` can go. That option controls whether the schema is transformed for Claude compatibility, and `true` is already the default.

The second call uses Valibot:

```ts
const NumbersResponse = v.object({ primes: v.array(v.number()) });

const message = await client.messages.parse({
  model: 'claude-sonnet-5-6',
  max_tokens: 1024,
  messages,
  output_config: { format: betaStandardSchemaOutputFormat(NumbersResponse) },
});
```

**Reviewer:** Two changes are needed. This helper is beta, so call `client.beta.messages.parse()`. Also wrap the schema with `toStandardJsonSchema` from `@valibot/to-json-schema`:

```ts
const NumbersResponse = toStandardJsonSchema(v.object({ primes: v.array(v.number()) }));
```

`betaStandardSchemaOutputFormat(schema, options?)` gets the JSON schema it sends from the schema's `~standard.jsonSchema` (Standard JSON Schema) interface. Where a library or version lacks that interface, the JSON schema has to be passed explicitly in the `jsonSchema` option, typed `Record<string, unknown>`. The response is validated and parsed with the schema's `~standard.validate`, which is used synchronously. After the fix, read the list from `message.parsed_output?.primes`.